**Starting self-hosted sessions in auto mode**

Routine tool calls, including `Bash` network requests, involve no human approval on the default pre-approved tool set or in auto mode, so the network boundary limits their reach. Before pinning auto mode for a Claude Code self-hosted environment (Team and Enterprise public beta), put default-deny network egress and the rest of the hardening in place. The runner passes its own flags to your wrapper script, and Claude Code applies the last mode flag it finds, so the wrapper or `command` hook appends `--permission-mode auto` after `"$@"`. It applies until a client chooses a mode.

```bash
exec "$CLAUDE_RUNNER_CLAUDE_BIN" "$@" --permission-mode auto
```